`inferenceVertexOAuthLoginHint` is the Claude Desktop MDM (mobile device management) key for the Vertex OAuth login hint. It takes a string and is deployed through a plist or the registry. Claude Desktop v1.12603.0 (2026-06-11) added it as the single new key listed for that release. The JSON form for local-file or bootstrap remote configuration drops the Vertex prefix and becomes `inference.credential.loginHint`.

```json
{
  "inference": {
    "credential": {
      "loginHint": "<string>"
    }
  }
}
```